**Subcommands for ai-inventory?**

The ai-inventory skill, the EU AI Act system register in the ai-governance-legal plugin of Anthropic's claude-for-legal repository, gives this argument hint:

```
[list | add | edit <id> | classify <id> | show <id>]
```

Running it with no argument, or with `list`, shows the inventory table. The `add` argument starts the Add interview for a new system. With `edit <id>`, Claude shows the current record, asks what to change, updates one field, confirms and writes. The `classify <id>` argument runs the classification walk-through on an existing record, updating its role, tier, `role_basis` and `tier_basis`. Finally, `show <id>` displays the full record.